**Predictable structure without forcing a tool**

An invoice-extraction service may have forced a tool call to get data in a fixed shape. In the Claude API, that approach returns a 400 error under extended thinking (deprecated), which rejects `tool_choice` `any` and `tool`. The values `auto` and `none` are accepted by extended and adaptive thinking alike. For a guaranteed shape of the tool input or of the answer while thinking is in use, the features to choose are strict tool use and structured outputs.